Moving a Claude vision workload from the Claude API to Amazon Bedrock can make some images too big. Bedrock stops at 5 MB per base64-encoded image, whereas the Claude API accepts up to 10 MB in base64-encoded form. A move to Claude Models on Google Cloud (Google managed) keeps the 10 MB base64-encoded figure, and claude.ai also takes images of up to 10 MB. Of these four, Amazon Bedrock has the lowest per-image size limit.